**`multiagent` on Amazon Bedrock**

The `multiagent` field, which lets a Claude Managed Agents agent delegate to other agents, accepts a single type on Amazon Bedrock. That type is the older `coordinator`:

```python
multiagent = {"type": "coordinator", "agents": [...]}
```

The newer `multiagent_20261001` type is not taken there. Advisor models, which an agent consults mid-turn, are also not available on Amazon Bedrock.